Yuki is starting her first TypeScript MCP server for a coworking space's member system and would like one working program to copy from, showing paging, size limits and structured results together.

The mcp-builder skill's SDK v2 guide, in the anthropics/skills repository, includes a complete example for this purpose. It is a single file containing two sample tools and serving both transports: stdio by default, and Streamable HTTP when `TRANSPORT=http` is set.

Each tool demonstrates different patterns. `example_search_users` shows pagination, the character limit on responses, and the two output formats, Markdown and JSON. `example_get_user` shows an `outputSchema`, the declared shape that its `structuredContent` must match. Yuki can model her member search on the first tool and her single-member lookup, which always returns JSON, on the second.